A developer runs an overnight agent that researches competitors for a furniture retailer, and she worries that one runaway job could keep spending until morning. Her current safeguard is a script that totals usage and tries to stop the job in time.

Claude Managed Agents (beta, header `managed-agents-2026-04-01`) has session budgets for this. A session budget is an optional hard ceiling on spend. The platform keeps pricing everything the session consumes at public list rates, a running total called the list cost, and it issues no new model requests once that total reaches the budget. Her watchdog script is replaced by the `budget` field, passed when the session is created. If she later starts these jobs through a deployment, the deployment accepts the same budget and applies it to each session it starts.